A school district has ended its contract with a lesson-planning service, and Fatima in IT has been asked to take it out of Claude for all staff. Emailing every teacher with instructions was her first idea.

The service was added as an organization's custom connector, a link from Claude to a remote MCP (Model Context Protocol) server, and it can be removed for everyone at once. On Team and Enterprise plans, Owners and Primary Owners can do this. On Enterprise plans, people with a custom role that includes Manage access to Libraries can too, which covers Fatima. She goes to Organization settings > Connectors, opens the three-dot menu on the connector's row, and selects the option that removes it for everyone, such as "Remove from your organization" or "Remove from your team." She then follows the prompts.